**Why the token is missing from a retrieved `static_bearer` credential**

No token appears when Anthropic's example vault credential is read back through the Claude API, since responses always leave out sensitive fields. What remains visible is the kind of authentication, `"type": "static_bearer"`, and the `mcp_server_url`, which is `https://example-server.modelcontextprotocol.io/sse` in the example. Those two values are the whole `auth` object in the sample response of the beta Retrieve a Credential endpoint.